A value shaped like `clid_01ABcDeFgHiJkLmNoPqRsTuV` in Sign in with Claude code is the app's client ID, sent as `client_id` in the authorization URL. It is issued through app setup, so the first task in adding Sign in with Claude (a Claude Platform Beta Service) is to set up the sign-in app. Once that OAuth app is registered, platform.claude.com is where the developer finds the real ID to copy into the back end.